**Q: Doesn't a company have to clean up its data before Athena Intelligence's agents can work with it?**

Athena's CEO says that advice is out of date. In Anthropic's case study, Brendon Geils said, "Last year, we would say 'you need to clean your data first.' Now, the agents are better than humans at handling messy data." The case study illustrates this with a global food and beverage company that came to Athena Intelligence while business units were being renamed, databases were being merged, and legacy systems were full of conflicting records. A prior AI platform had failed in that same environment because it needed clean, consistent data to function. The comparison with humans is Geils's own claim.